**History panel for tool runs in the MCP Inspector**

**History** is a panel in the Tools tab of the MCP Inspector web client, placed below the argument form and the result. It records every call you make to a Model Context Protocol tool, keeping up to 20 runs per tool, and lists each with its outcome, time and duration. Expanding an entry reveals the arguments that were sent and the full result envelope. The record is tied to the session: it is cleared when you disconnect or switch to another server.